**One chatty research worker burns most of our session's money. Can I fence off part of the budget for the other agents?**

No. A budget on a Claude Managed Agents (beta) multiagent session is one cap shared by every thread in the session, and per-thread caps don't exist. Whatever the research worker's thread spends comes out of the same total that the coordinator and the other workers draw on.

Pricing, however, is per thread: each thread's consumption counts against the cap at the price of the model that served it. Because every agent takes its model from its own config, putting that worker on a cheaper model lowers the price at which its usage is counted. The budget amount is expressed in cents, so "500" means $5.